Fatima, a product manager learning to prototype, installed Claude Code a minute ago. `claude` doesn't run yet, and the installer's text is still on her screen. Scrolling up is the quickest way to learn what to do, because two lines there point to different next steps.

If she sees `Added to PATH`, the installer already updated PATH, the list of directories her shell searches for programs. She only has to do what the `Next:` line says, such as opening a new terminal.

If she finds `Setup notes:` instead, a fix is printed for her to follow. On macOS and Linux it accompanies `Native installation exists but ~/.local/bin is not in your PATH.` On Windows the message reads `Native installation exists but C:\Users\you\.local\bin is not in your PATH.`